**Sign in with Claude PAR: which endpoint, which fields?**

For a pushed authorization request (PAR), where your back end submits the authorization values directly, POST JSON to `https://auth.claude.com/v1/oauth/par`. The feature is in beta, and no SDK covers `auth.claude.com`, so this Python example uses `httpx`:

```python
response = httpx.post(
    "https://auth.claude.com/v1/oauth/par",
    json={
        "response_type": "code",
        "client_id": CLIENT_ID,
        "redirect_uri": REDIRECT_URI,
        "scope": "openid email",
        "state": state,
        "nonce": nonce,
        "code_challenge": code_challenge,
        "code_challenge_method": "S256",
        "client_assertion_type": JWT_BEARER,
        "client_assertion": client_assertion(),
    },
)
```

`CLIENT_ID` and `REDIRECT_URI` are your app's values, and `JWT_BEARER` is a constant holding the assertion type. `client_assertion()` is your function returning the short-lived JWT from your identity provider. `"openid email"` is an example scope. Public clients drop the last two fields.